An on-call agent's first diagnosis can be wrong, even when it has access to tools and incident history. Anthropic CI engineer Sachin Malhotra said as much in August 2026 about the Claude agent that answers his team's CI/CD incidents, adding that the intuition and experience of people still count. Engineers and Claude therefore troubleshoot together, each able to redirect the inquiry or propose a new hypothesis as it unfolds. Claude Tag makes this possible, and Malhotra called it multi-player mode.